To limit who may start a new security Project, or to let certain people view, triage, or manage every Project, a Claude Enterprise admin edits the capabilities in custom roles. That is how role-based access control (RBAC) roles gain or lack those permissions. A Project groups repositories for access control and billing. The feature governed this way is Claude Security, currently in beta, and its switch is in the admin console at claude.ai/admin-settings/claude-security.